The `inference_geo` value on a Claude Managed Agents agent (beta), which pins where its model requests are served, has to appear in the workspace's `allowed_inference_geos` list. The one exception is a workspace where `allowed_inference_geos` is set to the literal `"unrestricted"`, which lifts the membership requirement. Any value that fails this rule produces a 400 error at the time the agent is saved.